The `rmcp` dependency line in the Rust MCP (Model Context Protocol) client tutorial, docs version 2026-07-28, asks for version `"3.4"`, switches default features off, and turns on exactly three features: `client`, `transport-io` and `transport-child-process`. The result is that only the client half of the Rust MCP SDK is enabled, working over a child-process stdio transport.

```toml
rmcp = { version = "3.4", features = [
    "client",
    "transport-io",
    "transport-child-process",
], default-features = false }
```